**snapchat-ads-audience-review**

The skill snapchat-ads-audience-review examines the audiences of Snapchat Ads ad sets. Its review covers four points: overlap, prospecting, retargeting and test design. The skill is included in Snapchat Ads – Automations.app, a plugin that is listed in the Claude marketplace on claude.com and offers 12 Snapchat Ads skills.